A newly hired sales director asks for everything about a major customer account, and forty items come back. He cannot read them all before his first meeting. The knowledge-synthesis skill of the enterprise-search plugin, in Anthropic's knowledge-work-plugins repository, treats 15+ results as a large result set and tells Claude to give a high-level synthesis with the option to drill down:

```
[Overall answer based on most relevant results]

Summary:
- [Key finding 1] (supported by N sources)
- [Key finding 2] (supported by N sources)
- [Key finding 3] (supported by N sources)

Top sources:
- [Most authoritative/relevant source]
- [Second most relevant]
- [Third most relevant]

Found [total count] results across [source list].
Want me to dig deeper into any specific aspect?
```

The overall answer rests on the most relevant results, and each key finding shows how many sources support it. The top sources, the total count across sources and the closing offer let the director choose which aspect to pursue.